**Explicit `TRACEPARENT` in `options.env`**

`TRACEPARENT` set explicitly in `options.env` turns off the Claude Agent SDK's automatic trace-context injection. Normally the SDK injects W3C trace context from the OpenTelemetry span that is active when `query()` is called. Supplying the variable yourself skips that step and pins a specific parent context. In TypeScript, `env` replaces the inherited environment, so spread `process.env` first:

```typescript
const options = {
  env: {
    ...process.env,
    // ... exporter configuration ...
    // pinnedParent is a trace context value that your code supplies.
    TRACEPARENT: pinnedParent,
  },
};
```